# Briefing for new team members: safety controls in Claude Code

Claude Code's permission system is built in layers: prompt-injection detection, static analysis, sandboxing and human oversight. On a fresh install, a small set of safe commands is already pre-approved. Anything that you pre-allow with the `/permissions` command is added on top of that baseline.

**Auto mode** hands permission decisions to Claude. Before an action runs, classifiers evaluate it. Safe operations are approved automatically, while risky ones are still flagged. You are not locked into the mode you started with, since Shift+Tab switches permission modes at any time during a session.

**The sandbox** is opt-in through `/sandbox`. It is an open-source runtime that runs on your machine, supports file isolation and network isolation, and improves safety while reducing permission prompts. It offers three modes:

- Sandbox BashTool, with auto-allow
- Sandbox BashTool, with regular permissions
- No sandbox

Sandboxing is off by default, and an organization's policy may disable it.

**A restricted agent** narrows the tools that are available. A custom agent is a Markdown file with frontmatter settings followed by a prompt. Saved as `.claude/agents/ReadOnly.md`, this definition is limited to the Read tool:

```
---
name: ReadOnly
description: Read-only agent restricted to the Read tool only
color: blue
tools: Read
---

You are a read-only agent that cannot edit files or run bash.
```

Running `claude --agent=ReadOnly` starts a session with that agent, which suits a first day spent reading an unfamiliar codebase.